**Q: I fixed my endpoint, but `last_error` on my Anthropic telemetry destination still has a message in it. That must mean deliveries are still failing, doesn't it?**

Not necessarily. A later successful delivery doesn't clear `last_error` or `last_error_at`, so a message can remain after the problem is fixed. Those two fields always change together: `last_error` describes the most recent failed delivery, and `last_error_at` gives its time.

Compare timestamps instead. If `last_success_at` is later than `last_error_at`, a delivery has succeeded since that failure. All three fields are under `items.delivery_health.traces` in the `anthropic_telemetry_destinations` data source of the Anthropic Terraform provider.